**Worked Example: A Weekly Sales and Marketing Review**

Suppose a sales manager uses the Windsor.ai for CRM & Pipeline plugin in Claude and wants to prepare a weekly review from the team's CRM (customer relationship management system) and ad accounts.

She starts with `/weekly-marketing-sales-summary`. It sets the last 7 days against the 7 days before on five measures: ad spend, leads, new deals, won deals and won revenue.

Her next question is who came in that week. The `/new-leads` command lists the new leads and contacts of the last 7 days, each with source, owner and stage. It also shows the leads that have had no follow-up yet.

To see where deals stand, she runs `/pipeline-report`, which reports the CRM pipeline by stage, value and owner. That command draws on HubSpot, Salesforce, Pipedrive, GoHighLevel, Zoho or ActiveCampaign.

If the summary shows a change in spend or revenue, `/ad-spend-to-revenue` offers a per-platform view. It places each platform's ad spend next to the leads, deals and won revenue the CRM attributes to that platform, and adds cost per lead and return on ad spend.

A follow-up question that calls for a ranking or a trend suits the crm-insights skill. Working through Windsor.ai, it reports, ranks, compares and trends CRM performance across HubSpot, Salesforce, Pipedrive, GoHighLevel, Zoho CRM and ActiveCampaign.